The house artifact style of Anthropic's small-business plugin, the shared look for HTML pages its skills produce, has every component read its colors from tokens, which are CSS variables. A literal hex value never appears in a component rule. The status pill rules show the pattern:

```css
.status--good { background: var(--good-soft); color: var(--good); }
.status--warn { background: var(--warn-soft); color: var(--warn); }
```

Because of this, a single override point, either brand colors or the dark-mode block, recolors the whole page correctly.